# Troubleshooting: a self-hosted Claude Code session ended without pushing

This entry applies to Claude Code self-hosted environments (public beta, Team and Enterprise plans) that use the reference `Stop` hook, `stop-hook-nudge.sh`, which prompts Claude to commit and push when it finishes responding.

**Claude was prompted, but nothing reached the remote.** The hook prompts no more than once per turn, and the turn ends even when the commit or push fails. Open the session, find git's error message, and fix what it names. Two prerequisites are worth checking, because the hook only prompts and does no git setup:

- A commit needs an identity. Set `user.name` and `user.email` in the runner image, or start the runner with `--configure-git`.
- A push needs credentials. Use Anthropic-managed git, or supply credentials in git config that ships in the image.

**Claude was never prompted, and the checkout is large.** The hook may have timed out, which ends the turn with no prompt. The reference settings allow 10 seconds, and the script's `git status` runs without `core.fsmonitor`, so a big working tree can take longer. Raise `timeout` in the Stop hook settings, then restart the runners. This hook entry uses 60 as an example value:

```json
{
  "type": "command",
  "timeout": 60,
  "command": "\"$CLAUDE_CONFIG_DIR/hooks/stop-hook-nudge.sh\""
}
```

**Claude was never prompted, and the checkout is small.** The script examines the directory in `$CLAUDE_PROJECT_DIR`, and it deliberately says nothing when that directory is not a git repository or has no remote configured. These are the checks it makes:

```sh
git -C "$CLAUDE_PROJECT_DIR" rev-parse --git-dir
git -C "$CLAUDE_PROJECT_DIR" remote
```

If the first command fails or the second prints nothing, the silence is expected.